**Q: Since the revenue and EPS chart in S&P Global's earnings preview covers eight quarters, the revenue growth chart has eight bars too, doesn't it?**

It doesn't. In the report template for the earnings-preview-beta skill (S&P Global plugin, anthropics/financial-services repository), `createRevGrowthChart` is passed only the quarters where year-over-year growth can be computed, the most recent 4. It colors a bar green when growth is zero or positive and red when it is negative:

```js
backgroundColor: growthData.map(v => v >= 0 ? COLORS.green + 'cc' : COLORS.red + 'cc'),
```

The eight-quarter figure comes from `createRevEpsChart`, a combo chart that draws revenue as bars against the left `y` axis and diluted EPS as a line against a right-hand `y1` axis.